Deletion is what ends the storage of a transcript when agents coordinate in Claude Managed Agents (beta), because sessions hold state and their transcripts stay until removed. The rule spans three endpoints: `/v1/environments`, `/v1/agents` and `/v1/sessions`. Apart from self-hosted Managed Agents under Legacy ZDR, multiagent orchestration therefore carries the status "Not eligible" for zero data retention, abbreviated ZDR.